Hassan runs search for a chemistry supplier. His two existing search methods are already blended into one ranking, and he now wants a third that follows links between related compounds. He fears rewriting the blending code.

With the multi-index `Retriever` design from Claude Academy's course Building with the Claude API, no rewrite is needed. Every index in that Python RAG (retrieval-augmented generation) pipeline implements the same `SearchIndex` protocol, which consists of `add_document()` and `search()`. A new method, whether a keyword-based index, a graph-based search or a specialized domain index, only has to implement those two methods. Hassan writes his graph-based class with them and passes an instance to the constructor, `def __init__(self, *indexes: SearchIndex)`, next to his `VectorIndex` and `BM25Index`. The `Retriever` then includes it automatically in reciprocal rank fusion, the step that merges the ranked lists.